**Q: I'm new to the Anthropic Go SDK, and my team wants to script the handling of our organization's plugins. Before I dig in, can someone give me a map of what's available?**

A: The entry point in anthropic-sdk-go is `client.Organization.Plugins`. It has five methods for the plugins themselves: `New` creates one, `Get` reads one, `Update` changes one, `List` returns the organization's plugins, and `Delete` removes one. Three sub-resources sit beneath it, each reached as a nested field. `client.Organization.Plugins.Versions` covers a plugin's versions, with `New`, `Get`, `List` and `Download`. `client.Organization.Plugins.InstallationSettings` offers `Update`, `List` and `Remove` for installation settings. `client.Organization.Plugins.Shares` has `List` for a plugin's shares. All of these calls use paths that begin with /v1/organizations/plugins.